**How a saved password reaches an in-network request**

Months ago, Olu saved the ticketing system's bearer token in his organization's settings for Claude Tag, Claude in Slack. The company is now moving sessions onto runners inside its own network, and he asks whether he must re-enter the token on those machines.

By default he doesn't have to. In a self-hosted environment, Claude uses connectors through a self-hosted Agent Proxy, and credentials saved in the organization's settings are one of the sources that proxy can add to a request. Anthropic stores the credential. When a request needs a static secret, such as a bearer token, a password, or an AWS secret access key, the secret itself goes to the proxy.

One setting changes this: the proxy accepts secrets from the organization's settings by default but can be set to refuse them, in which case Anthropic refuses requests through it that need saved secrets.